Halfway through an agent's work on a building-cost estimate, a construction planner realizes that he forgot to attach the supplier price folder. He asks his developer to add it to the running session.

That is not possible with Claude Managed Agents on Amazon Bedrock. The `resources` of a session's sandbox cannot be changed after the session is created. They are fixed by the request to the beta Create Session endpoint, `POST /anthropic/v1/sessions`, whichever types it lists: `memory_store`, `s3_mount` (an S3 folder), `s3_object` (one copied S3 file) or `sandbox_path` (something the sandbox already holds).

To attach the price folder as a resource, the developer creates a new session whose `resources` array includes it. One request allows at most 8 `memory_store` entries and 20 entries of the other types together.